New hires on Fatima's team followed a checklist before their first Claude Code session in the main repository: install dependencies, generate config files, seed a local database. A second checklist covered periodic cleanup. People skipped steps in both.

Claude Code 2.1.10 (January 17, 2026) added the `Setup` hook event, meant for repository setup and maintenance operations. A hook event is a point to which custom actions can be attached, and this one could be triggered by any of three CLI flags:

```bash
claude --init
claude --init-only
claude --maintenance
```

Fatima moved her checklist steps into a hook on the `Setup` event. A new hire could then trigger it by starting Claude Code with one of the flags, `--init`, `--init-only` or `--maintenance`, in place of working through the list by hand.